# From Initialization to Completion: What the Metadata Records

The clinical-trial-protocol skill in the healthcare plugin of anthropics/healthcare leaves a record of its progress in two JSON files. When the workflow finishes, `waypoints/intervention_metadata.json` lists six `completed_steps` in this order:

1. `00-initialize-intervention`
2. `01-research-protocols`
3. `02-protocol-foundation`
4. `03-protocol-intervention`
5. `04-protocol-operations`
6. `05-concatenate-protocol`

The last entry corresponds to Step 5, "Concatenate Final Protocol", defined in `references/05-concatenate-protocol.md`. It is the closing step of the skill, and its job is to merge the files written in Steps 2, 3 and 4 into a single protocol in markdown.

Step 5 has its own internal sequence. Prerequisites are verified first, concatenation comes second, and verification of the complete protocol is third. The metadata update is the fourth stage, followed by a completion summary as the fifth.

During that fourth stage, `intervention_metadata.json` also receives `protocol_status` "complete" and `final_protocol_file` "waypoints/protocol_complete.md". The second record, `waypoints/02_protocol_metadata.json`, is updated with fields that include these:

```json
{
  "protocol_version": "1.0 Draft",
  "regulatory_pathway": "[IDE or IND]",
  "protocol_status": "complete",
  "final_protocol_file": "protocol_complete.md",
  "step_2_status": "completed",
  "step_3_status": "completed",
  "step_4_status": "completed",
  "step_5_status": "completed",
  "sections_completed": [1, 2, 3, 4, 5, 6, 7, 8, 9, 10, 11, 12],
  "sections_pending": []
}
```

IDE is the pathway for medical devices and IND the pathway for drugs. The two files name the final protocol differently: one value includes the `waypoints/` prefix and the other omits it. The `notes` in `02_protocol_metadata.json` label the protocol a draft for planning purposes that still requires biostatistician review, clinical expert review, IRB approval and FDA feedback.